**Which of the ElevenLabs cookbook's project ideas are for home or personal use?**

Two ideas in the ElevenLabs <> Claude cookbook fit that description most directly. The Voice-Activated Smart Home is a natural conversation interface for controlling home devices. Instead of simple on/off commands, you ask complex questions such as "Is it cold enough to turn on the heater?"

The Personal Voice Journal is a daily journal that you keep by speaking your thoughts. According to the cookbook, Claude can organize the entries by theme, track your mood over time and surface relevant past entries when you need them. The cookbook presents both as projects to build once you are comfortable with its voice assistant.